The `journal-entry-prep` skill in Anthropic's finance plugin says every journal entry should have seven supporting items:

1. Description/memo: a clear, specific statement of what the entry records and why
2. Calculation support: how amounts were derived (formula, schedule, source data reference)
3. Source documents: references such as PO numbers, invoice numbers, contract references, payroll register
4. Period: the accounting period it applies to
5. Preparer identification: who prepared it and when
6. Approval: evidence of review and approval per the authorization matrix
7. Reversal indicator: whether it auto-reverses and the reversal date